**Troubleshooting weak answers in a Claude project**

A Claude project combines a knowledge base (uploaded documents that Claude references in every chat in the project) with project instructions (guidance applied to every conversation). When responses disappoint, one of these causes is worth checking.

**Claude cites old figures or superseded policies.** The knowledge base may contain outdated documents, and outdated documents can lead to outdated responses. Go through the project's files, update what has changed, and repeat that review periodically.

**Tone or format varies from chat to chat.** Look at the project instructions. Vague wording leads to inconsistent results, so replace general wishes with specific requirements, such as "Always include a call-to-action at the end of marketing copy."

**An answer draws on the wrong material.** Name the document you mean in your question, which helps Claude focus its search. For example: "Based on our Q3 report, what were the top customer concerns?"

**It is hard to tell the files apart.** Generic names like "report.pdf" give no clue to the contents. Prefer descriptive names such as "Q4-2025-Sales-Report.pdf".

**Claude misses links between two documents.** Check whether both are in the same project. Keeping related files together in one project helps Claude draw connections between them, so move the companion document into the project where the question is being asked.